A legal operations specialist at a small startup hasn't hooked up the team's ticket system, shared drive or chat tool yet and asks whether launch reviews can still happen. With the product-legal plugin from Anthropic's claude-for-legal repository, they can. The practice profile's "Available integrations" table lists three integrations, each marked ✓ or ✗, with a fallback for each.

If there is no launch tracker (Jira, Linear or Asana), the user pastes or links product requirements documents (PRDs) for each review. If there is no document storage (Drive or SharePoint), review memos are saved locally and the seed documents, meaning past launch reviews, are pulled manually. If Slack is missing, triage replies are delivered inline instead of posted.

Once a tool is connected, this command refreshes the table without repeating the interview:

```
/product-legal:cold-start-interview --check-integrations
```